**`tool_search`: on-demand discovery and loading**

`tool_search` is a server tool in the Claude API built for very large tool collections. It discovers tools and loads them on demand, and that is how Claude can work with thousands of them. Being a server tool means that it runs on Anthropic's infrastructure and that your application supplies no handler code for the search.